Running every task of a SWE-bench Pro subset at `high` effort cost $0.29 USD per task with Claude Opus 5.5 and solved 95.3%. A little over half that spend, about $0.17 USD, reached about 97% when tasks began at `low` and the 13% that failed the benchmark's tests were repeated at `high`. Beginning at `medium` instead also reached about 97%, for about $0.24 USD. Both figures count the failed first attempts. Anthropic computed them task by task from its effort runs, for the policy known as re-running failures at higher effort.